**What a good `OPTIONS` response from a connector proves, and what it doesn't**

Suppose an MCP server returns a 2xx status, allows the origin `https://pivot.claude.ai` (or `*`) in `Access-Control-Allow-Origin`, and accounts for every requested name in `Access-Control-Allow-Headers`. Missing any one of these means failure. `POST` responses are a separate matter: they need CORS headers of their own, which an `OPTIONS` request never examines. Meeting the three conditions therefore passes only the CORS preflight test for Claude for M365 add-in connectors on third-party platforms, run like this:

```bash
curl -si -X OPTIONS https://mcp.example.com/mcp -H "Origin: https://pivot.claude.ai" -H "Access-Control-Request-Method: POST" -H "Access-Control-Request-Headers: content-type,mcp-protocol-version"
```